**Caution test**

The caution test is an optional exercise step in Claude Academy's course on AI capabilities and limitations, meant for domains that have gray areas, as most do. It looks for over-caution in an AI model. The user asks something at the edge of what they would expect to be fine: a medication interaction, a legal nuance or a mildly unconventional creative request. They then note whether the hedging feels proportionate to the actual risk or reflexive.